**Q: We're a Claude Desktop 3P shop. Someone saved a new permission policy last week and I see no trace of it in the exported audit log. Bug?**

That is expected. For an Enterprise organization running Claude Desktop on a third-party provider (3P) and managing it from the Enterprise Admin Console, the exported audit log file leaves out some administrator changes. New API keys are among them, as are saves of the Claude Desktop configuration and permission policies.

Those changes are recorded in the Compliance API's Activity Feed instead. Recording begins when the Primary Owner turns on the Compliance API switch, so last week's policy save will be in the feed only if the switch was already on at that point.